**How to locate every Claude Tag Bundle that holds a plugin (Python SDK)**

Stopping a plugin from loading in Slack involves finding each Claude Tag Bundle that lists it. A Bundle loads its plugins into Claude's sessions wherever it's attached. This script uses the beta Claude Tag API, which requires a Claude Enterprise organization.

Start outside the script by deleting the plugin's ID from any list that your pipeline sends. Otherwise the pipeline can add the plugin back after you remove it.

Next, list your Bundles, collect their `capp_` IDs, and pass them to this function:

```python
import anthropic

client = anthropic.Anthropic()

def bundles_holding(plugin_id, bundle_ids):
    found = []
    for bundle_id in bundle_ids:
        result = client.beta.organization.claude_tag.bundles.plugins.retrieve(bundle_id)
        if plugin_id in result.plugin_ids:
            found.append(bundle_id)
    return found
```

The `retrieve` method takes a Bundle ID and returns that Bundle's `plugin_ids`. For each match, call `update` on the same `client.beta.organization.claude_tag.bundles.plugins` resource with the Bundle ID and a complete `plugin_ids` list, freshly read, that omits the plugin. The list that you send replaces the old one.

The script's output isn't the full picture, and two situations call for claude.ai:

- **The API refuses a Bundle.** Some Bundles can't be changed through the API, so remove the plugin from those in claude.ai.
- **The plugin is attached somewhere else.** Listing and reading Bundles can miss attachments to all of Slack, to a Slack workspace, or to a Slack channel where an admin or a member added the plugin.

Even after these removals, a session that was already running might keep the plugin.